Adriana Gill is a freelance web developer who works in Claude Code every day. A colleague mentions that Anthropic has a way to make long sessions start answering sooner, and she wonders whether she needs to switch something on to get it.

She probably does not. The feature is message threads, which Anthropic announced in public beta on November 2, 2026, and they are on by default for most Claude Code users. The default covers most users, not all of them.

A message thread begins with a request that holds the full conversation. Later requests send just the new messages and the ID of the previous response, which makes them smaller. Adding the `thread` parameter and the `message-threads-2026-08-12` beta header is the step for developers using threads in their own requests, so Adriana would take it if she wrote her own integration with the Claude API.